Priya builds a market-research tool on Claude's Managed Agents beta. One session has spawned several helper threads, and she wants to mark one finished helper as put away. Her first draft sends a JSON body with the thread's identifier, and she is unsure whether that is the right shape.

The call she needs is Archive Session Thread in the Claude API. A thread is an execution line within a session; every session has one primary thread and zero or more child threads. The endpoint is:

```
POST /v1/sessions/{session_id}/threads/{thread_id}/archive
```

Both identifiers travel in the URL path: the session ID first, then the thread ID. Anthropic's example requests send no request body at all, so Priya can drop her JSON payload. Because the endpoint belongs to the beta, the examples also send the header `anthropic-beta: managed-agents-2026-04-01`.